Employees at a publishing house keep asking the help desk the same question: should they open a conversation or start a delegated task, and why are these separate places? The administrator of their Claude Enterprise plan wants the two combined on every device.

On Enterprise plans, the unified Claude experience does this. It brings Chat and Claude Cowork, the product in which Claude executes multi-step tasks for a user, together on web, desktop, and mobile. It does not need the "Cowork in the cloud" setting, which an Owner otherwise turns on to offer Cowork on web and mobile.

Eligibility should be checked first. The unified experience is not yet available to organizations with zero data retention, the HIPAA-ready configuration, or customer-managed encryption keys. The Help Center's setup article for the unified Claude experience covers availability and how admins manage it.